**Q: To use the Ralph Loop plugin, I need to wrap Claude Code in my own `while true` shell script, right?**

No. The Ralph Loop plugin runs the loop inside your current Claude Code session, so no external bash loop is needed. It relies on a Stop hook, a script at `hooks/stop-hook.sh` that intercepts Claude's attempts to exit. You run the command once:

```bash
/ralph-loop "Your task description" --completion-promise "DONE"
```

From there the cycle is automatic. Claude Code works on the task and tries to exit, the Stop hook blocks the exit, and the hook feeds the same prompt back. Those steps repeat until completion. Blocking the normal session exit is what creates the plugin's self-referential feedback loop.